**A memory version with no content or path but an intact actor**

A snapshot in a Claude Managed Agents (beta) memory store can have its text, its hash, its size and its location cleared while still showing who made the change and at what time. In field terms, `content`, `content_sha256`, `content_size_bytes` and `path` are emptied, and the actor and timestamps stay. A developer gets this result by sending a `POST` to `/v1/memory_stores/{memory_store_id}/memory_versions/{version_id}/redact` with the `agent-memory-2026-07-22` beta header. The name of that operation is RedactMemoryVersion.